A technical writer is drafting help text for an app that embeds Zoom meetings. She has to describe each thing Zoom's AI assistant can do in a call and match it to the label the developers use in code.

The partner-built Zoom plugin for Claude, part of Anthropic's knowledge-work-plugins repository, has a reference on AI Companion in the Zoom Meeting SDK that lists three features, each with a constant:

- `QUERY` is the Query feature, for asking AI Companion questions during the meeting.
- `SMART_SUMMARY` is Smart Summary, which auto-generates a meeting summary.
- `SMART_RECORDING` is Smart Recording, which highlights key moments in the recording.

Developers pass a constant to the AI Companion controller to test one feature. With the Android controller in `aiController`, the summary check is:

```java
boolean hasSummary = aiController.isFeatureAvailable(AICompanionFeature.SMART_SUMMARY);
```

Her help text should add that the features depend on account and meeting settings.